**How does Claude know how big my browser page is if I never tell it? Our harness sometimes resizes the window mid-run.**

It works the size out from your screenshots, which is why mid-run resizing is worth removing. The `browser_toolset_20260801` toolset on the Claude API declares no display dimensions. Supported models, `claude-opus-5-5` for example, infer the viewport size from the screenshots you return, so keep them all one consistent size.

Coordinates live in the pixel space of a full-viewport `screenshot`. The origin is the top left of the rendered page, and no desktop or window frame surrounds it. Zooming leaves that frame unchanged: the `region` passed to `zoom` is in full-viewport pixels, and so is any coordinate that Claude emits after it has received the zoomed image.